Suppose a script lists message batches through the beta namespace of the Anthropic PHP SDK and has to see every batch, beyond the first page that the Claude API returned. That job needs more network requests, starting from the current page and continuing through the rest, and `pagingEachItem()` performs them. When the page already in hand is enough, call `$page->getItems()`, which stops at that page's items.

```php
$client = new Client();

$page = $client->beta->messages->batches->list(limit: 20);

foreach ($page->pagingEachItem() as $item) {
    echo $item->id, PHP_EOL;
}
```